When someone tuning the latency of a Claude API application lists which changes carry a price, the list includes more than dedicated features like hedged requests, pre-warming and fast mode. Two ordinary configuration choices are on it too. Switching to a larger model is a paid latency lever, and so is raising the effort level. Each therefore triggers the question of how far cost per task may rise, and an unanswered question defaults to no extra cost.